Long unattended runs in Claude Code's auto mode suit a backend engineer well, with one exception. When the sandbox blocks a Bash command and Claude tries it again outside the sandbox, he wants to be asked first. He doesn't want to forbid those retries, because some are legitimate.

Claude makes such a retry with the `dangerouslyDisableSandbox` parameter, which Claude Code permits while `sandbox.allowUnsandboxedCommands` is `true`, its default. Whether a prompt appears before the retry depends on the permission mode and on the permission rules in effect. To be prompted on Bash retries in auto mode and in `bypassPermissions` mode, he adds an ask rule, a permission rule that makes Claude Code ask before proceeding, with this text:

```text
Bash(dangerouslyDisableSandbox:true)
```

If he later decides that no retry should leave the sandbox, setting `sandbox.allowUnsandboxedCommands` to `false` turns the retries off.